The mandatory charts list in the initiating-coverage skill's quality checklist names four charts that an initiation report must embed. Revenue by Product is a stacked area chart, Revenue by Geography is a stacked bar chart, DCF Sensitivity is a heatmap, and the fourth is the Valuation Football Field. The checklist is part of Task 5 (Report Assembly), the final task of the skill, which lives in the equity-research plugin of Anthropic's anthropics/financial-services repository.